What a person approves must be what actually runs on the desktop. That breaks if a tool input hides invisible characters, which is a real risk when the model is passing along content from the screen. Serializing with `JSON.stringify` leaves non-ASCII characters untouched, so an extra escaping pass is required before the tool and its input are displayed. For `computer_toolset_20260801`, the beta computer toolset in the Anthropic TypeScript SDK, that pass belongs in your `confirm` callback.

```ts
// inside confirm(ctx); askUser is your own prompt
const escape = (ch: string) => `\\u{${ch.codePointAt(0)!.toString(16)}}`;
return askUser(`Allow ${ctx.member}?\n${JSON.stringify(ctx.input, null, 2).replace(/[^\n -~]/gu, escape)}`);
```